**How to choose what a Message Batches item does with an invalid thinking block**

On models with preserved thinking, such as `claude-opus-5-6`, every thinking block that you send back goes through the prefix check. A block fails when something before it changed after Claude produced it, or when a thinking block between others was left out or moved. These steps set how a batch item reacts to that failure.

1. **Put the setting in the item.** The `block_binding` object, which holds `prefix_mismatch_behavior`, belongs in that item's `params.thinking`. This fragment shows only the relevant fields:

   ```json
   {
     "params": {
       "thinking": {
         "type": "adaptive",
         "block_binding": {
           "prefix_mismatch_behavior": "error"
         }
       }
     }
   }
   ```

2. **Use `"error"` when a changed history should stop the item.** If one of the item's thinking blocks fails the prefix check, the item resolves as `errored`. This suits a batch that tests whether your code alters conversations.

3. **Know what leaving it out means.** An item with `prefix_mismatch_behavior` unset never receives the 400 error that says "The block is bound to a different conversation." The API drops the invalid blocks instead, or, on some models, it can let them through. A batch of such items can finish without that error even though your code rewrote earlier turns.

4. **Fix the cause before sending an `errored` item again.** The same history still holds the change, so it fails the check again. The long-term fix is to make your code append-only.